`connection from a non-loopback address` is a proxy log warning for Claude Enterprise MCP tunnels, and its meaning depends on the deployment. On Helm, something other than the pod's tunnel client connected to the proxy. Check that `networkPolicy.ingress.enabled` is `true` and that your cluster's network plugin enforces NetworkPolicy. On Docker Compose, the warning appears for each request, and it's expected when `peer_addr` is the address of the `tunnel-client` container.